A small transit agency keeps route definitions as INI files in its timetable app's repository and wants them in JSON. So far, the lone developer has asked Claude for converted text and saved each answer into a new file by hand.

The text editor tool on Claude Platform removes that copying, because it lets Claude work directly with a code base, viewing and modifying text files instead of only suggesting changes. File format conversion is one suggested use. The developer provides the tool through the Messages API with type `text_editor_20250728` and name `str_replace_based_edit_tool`, and the application carries out the `view`, `create`, `str_replace` and `insert` commands.

The same tool supports other projects on that repository: integration into development tools or an IDE, a code review system in which Claude reviews code and improves it, a debugging assistant that diagnoses and fixes issues, and workflows that document code automatically.